The Zoom classic OAuth scope `phone:write:admin` is associated with APIs for phone sites, common areas and Zoom Rooms. The Zoom plugin for Claude (anthropics/knowledge-work-plugins) lists "Create a phone site", "Update phone site details" and "Delete a phone site" under it, plus APIs for site settings. For common areas the list includes "Update common area pin code" and "Generate activation codes for common areas". For Zoom Rooms under a Zoom Phone license it includes "Assign calling plans to a Zoom Room".